Production safety of a bash command can be judged before the tool is used with written instructions instead of a script, as the plugin-structure skill's advanced example in Anthropic's claude-plugins-official repository shows. The instructions call for looking at destructive operations, missing safeguards and potential security issues, and add that commands should be idempotent and reversible. In the `enterprise-devops` plugin this is a `PreToolUse` hook with `"matcher": "Bash"`, declared as a prompt hook:

```json
"type": "prompt",
"prompt": "Evaluate if this bash command is safe for production environment. Check for destructive operations, missing safeguards, and potential security issues. Commands should be idempotent and reversible.",
"timeout": 20
```